**`created_by.person_actor`**

`created_by.person_actor` is a read-only nested attribute of `anthropic_beta_bedrock_agent`, the Anthropic Terraform provider's resource for a Managed Agents agent on Amazon Bedrock. It describes a person with two strings. `issuer` holds the person's identity provider, and `subject` holds the person's subject at that identity provider. Neither string can be set in the configuration.

```text
created_by.person_actor.issuer
created_by.person_actor.subject
```